Kwame, an operations coordinator, is about to point a briefing agent at his team's Slack channel. He would like to read its output privately first, without colleagues seeing a rough attempt.

The daily-brief quickstart in the `anthropics/claude-quickstarts` repository, a scheduled deployment on Claude Managed Agents, supports a dry run through one setting. In `agents/daily-brief/deployment.md`, the state memory store, which holds the agent's bookmarks, ledger, notes, proposals and run records, is normally attached with `access: read_write`. For a dry run, Kwame sets it to `read_only`:

```yaml
  - path: ./memory_store_state.yaml
    access: read_only
    instructions: Your state. Bookmarks, ledger, notes, proposals, and run records.
```

The agent then posts nothing and prints the brief. The entry to change is `./memory_store_state.yaml`; the preferences store is already `read_only`. When he wants real posts in Slack, he restores `read_write`, the value that the quickstart ships with.